Mollie is listed as a plugin in the Claude marketplace on claude.com, where its page carries an "Add to Claude" link. The listing describes Mollie as covering five areas: online and in-person payments, subscriptions, funding, reconciliation and fraud prevention. It ends that description with the phrase "so growth never means more providers."